**What's a short Python way to approve everything a Managed Agents subagent is waiting on?**

With Claude Managed Agents (beta) and the Python SDK, loop over the IDs in the idle event's `stop_reason.event_ids` and send a `user.tool_confirmation` for each one. This code belongs inside the event loop of your tool confirmation handler, with `stop` holding the stop reason:

```python
for event_id in stop.event_ids:
    client.beta.sessions.events.send(
        session.id,
        events=[
            {
                "type": "user.tool_confirmation",
                "tool_use_id": event_id,
                "result": "allow",
            }
        ],
    )
```

Use it only in a session that has no custom tools and doesn't run in a self-hosted sandbox. Also note a timing risk: the idle event can arrive before the tool call events it lists, and confirming a call whose event hasn't arrived yet can return a 400 error.